Retrieving an archive token for a Zoom webinar uses the API Get a webinar's archive token for local archiving. In the partner-built Zoom plugin's list of classic OAuth scopes (Anthropic's knowledge-work-plugins repository), the local archiving webinar token scope has an admin form and no non-admin counterpart. Worded "View local archiving webinar token information", that scope is `webinar_token:read:admin:local_archiving`.